# The model picker in third-party Claude Desktop deployments

In a third-party (3P) deployment of Claude Desktop, two sources shape the model picker. The administrator's configuration decides which models appear and in what order, and a catalog supplies the labels. Version 2.110.0 (2026-09-15) introduced this arrangement.

## The catalog

With that release, model names, descriptions, and thinking or effort options began to follow Anthropic's published Claude Code model catalog, matching what first-party users see. The configured model list and its order stayed unchanged. By default the app fetches the signed catalog from `downloads.claude.ai` every 5 to 15 minutes. When that host cannot be reached, the app keeps the last catalog it fetched, or the copy bundled with the app.

Two keys change this behavior. Setting `modelCatalogEnabled` to `false` keeps the app's built-in labels and makes no catalog request. Setting `modelCatalogUrl` fetches the catalog and its signature file from a mirror inside your network, and the document is still verified against the key built into the app.

## Effort and starting model

The release also added three controls:

* `defaultModelEffort` sets the effort level at which the default model starts.
* `maxEffort`, placed on an `inferenceModels` entry, hides that model's higher effort levels and holds Code sessions to the cap.
* `alwaysStartWithDefaultModel` starts every new conversation or task on the default model, and stops saving a person's model and effort changes as their default.

The Code tab moved to the standard model picker at the same time, with effort shown as its own control beside the model name.